**We call a public internal class of the Anthropic Java SDK. Does SemVer protect us?**

*It's declared `public`, so I assumed it can only change in a major release.*

That assumption doesn't hold. The Anthropic Java SDK generally follows SemVer (semantic versioning) conventions, but two kinds of backward-incompatible change may be released as minor versions. The first describes your situation: changes to library internals that are technically public but not intended or documented for external use. A `public` modifier alone doesn't put a class outside that category. The second kind is any change that isn't expected to affect the vast majority of users in practice. If the class you depend on is an undocumented internal, a minor upgrade could change it in a way that breaks your code.